Reviewing the MCP tunnel that connects a translation agency's glossary servers to Claude Enterprise, an Owner spots a connect token that nobody remembers creating. A setup token leaked earlier in the week, and the engineer has just handed over the list of expected certificate authority (CA) fingerprints.

The Owner's job at this point is to compare **Certificates** on the tunnel's page with that list and to check every token. A certificate or token counts as unknown when no cluster or host uses it and no Owner recognizes it. The Owner revokes an unknown item, with one exception: when a running proxy might still serve an old or new CA from a qualifying case whose fingerprint was never recorded, no certificate is revoked. Whether or not the item gets revoked, the team moves on to the procedure for a compromised MCP tunnel.